**Scoring what an agent left behind**

An agent built on Claude that writes code, edits files or calls APIs with side effects produces changes that code can inspect. To score them, an eval gives every case its own throwaway checkout or container and examines it after the run. Do the hidden tests pass? Does the diff apply to only the intended files? Is the linter or typechecker clean, is the expected row or file present, was off-limits material untouched, and was the step budget respected? This inspection is a programmatic check of the end state, the main grader for such agents.